**Q: Last month I built tunnel images for our forward proxy. I've since verified a newer MCP tunnel release. Can I keep using my earlier builds?**

Rebuild them. In a Claude Enterprise MCP tunnel setup, images built for a forward proxy need to be based on the release that you're verifying. When the two releases differ, build the images again on the verified one. The rule covers any mismatch, whichever release is newer.

Identify the release by the chart version and the three `sha256:` digests on the MCP tunnel releases page, and compare it with what your earlier build used. If you built the forward proxy images on that same release, this rebuild rule doesn't apply.